A volunteer who hosts a book club's online evenings wrote a small Windows program to run them. He wants it to tell him when a member asks for automatic speech-to-text, and he wonders what to display when the request comes in unnamed.

The handler for this in the Zoom plugin's Windows Meeting SDK captions example (anthropics/knowledge-work-plugins) is `onRequestForLiveTranscriptReceived`, which the host receives when someone requests transcription. It takes the requester's ID and a flag, `bAnonymous`. The example logs who asked for the live transcript, printing "(anonymous)" in place of the ID when the flag is true and the numeric ID otherwise.

```cpp
void ClosedCaptionControllerEventListener::onRequestForLiveTranscriptReceived(
    unsigned int requester_id,
    bool bAnonymous
) {
    std::cout << "Live transcript requested by user " 
              << (bAnonymous ? "(anonymous)" : std::to_string(requester_id))
              << std::endl;
}
```